`res.JSON.Age.Valid()` shows the pattern for checking an optional property in the Anthropic Go SDK, with `Age` standing in for any response field. `JSON` is a special field holding metadata about each property. The call returns true only when the property was present, was not `null`, and unmarshaled successfully. Otherwise `res.Age` contains its zero value, since response fields are ordinary value types rather than pointers or wrappers.

```go
if res.JSON.Age.Valid() {
	fmt.Println("age:", res.Age)
}
```